# Worked example: clearing a CA from an MCP tunnel at the two-CA limit

A team's MCP tunnel in Claude Enterprise shows two unrevoked certificate authorities (CAs) under **Certificates**, called A and B here. A CA replacement stopped at the limit of two CAs. The procedure below applies to research preview tunnels only on release 3.0.0 or later.

**Listing.** The team prints a CA fingerprint for every install of the tunnel. A Helm install, queried with its own name and cluster context, prints A. A stopped Docker Compose install, queried from its own deployment directory, prints A as well. That install's added host uses the first host's CA. No proxy might be serving a certificate from an unprinted CA, so the in-use list holds only A.

**Checking readiness.** Care matters here, because requests fail immediately on an install whose CA is revoked, until an Owner adds it back or the CA is replaced. A replacement halted by the limit isn't considered under way, so it doesn't block revocation. The Helm install passes a tool call test on A. The stopped install serves no requests and needs no test, but its CA stays on the list.

**Comparing.** An Owner checks the list against the unrevoked CAs. B is missing from the list, so the Owner revokes it.

**Accounting for B.** The team's records show that B is the single entry for a CA that an install lost, and its key could not have been exposed, so it's accounted for. Had nobody been able to explain B, the team would also respond to a compromised tunnel, even after the revocation.

**A different result.** If both A and B were listed, nothing would be revoked. The team would make room by removing a cluster or host whose CA no other install shares. With none that fits, or with a one-install tunnel, it would contact its Anthropic account team.